After reading one round of tool results, Claude Sonnet 5.5 may think again and request more tools, so an application on the Claude API handles tool use as a repeated exchange. It seeds a conversation list with the user's first message, executes whatever was requested, sends the results back in a new request, and repeats until no further tools are wanted. The value that drives this repetition is `response.stop_reason`, checked in Python like this:

```python
full_conversation = [{"role": "user", "content": "..."}]  # the original message
iteration = 0
while response.stop_reason == "tool_use":
    iteration += 1
    # run the tools, extend full_conversation,
    # then reassign response with client.messages.create(...)
```